Two colleagues run the same test script against an edited conversation and get different outcomes: Luis's new account returns an error, and Farah's older one does not. They want identical behavior on both.

Thinking-block binding in the Claude API explains the gap. On Claude Sonnet 5.5, accounts created on or after August 31, 2026 reject a thinking block whose earlier conversation changed, while older accounts must opt in. A beta header plus an explicit setting makes both accounts match. In the Python SDK:

```python
try:
    result = client.beta.messages.create(
        model="claude-sonnet-5-5",
        max_tokens=16000,
        thinking={
            "type": "adaptive",
            "display": "summarized",
            "block_binding": {"prefix_mismatch_behavior": "drop_block"},
        },
        tools=tools,
        betas=["thinking-binding-controls-2026-08-01"],
        messages=messages,
    )
except anthropic.BadRequestError as e:
    print(e)
```

`"drop_block"` removes the stale block and continues without its reasoning, and `"error"` rejects the request instead. The 400s for a bad signature or a mismatched prefix both surface as `anthropic.BadRequestError`.